The setup script of a cloud environment determines what gets installed before Claude starts in a cloud thread. In a Claude project, where each task runs as a thread and every new cloud thread starts in the project's cloud environment, this script is the place to install command-line tools and packages that threads need. Tools present only on your own machine aren't there in a cloud thread. Projects are in public beta on Pro, Max, Ultra, Team, and Enterprise plans.